**Comparing Four Testing Skills in the Dart and Flutter Plugin for Claude**

Four skills in the Dart and Flutter plugin for Claude deal with tests. They differ in what they produce and in the Dart packages they rely on.

| Skill | What it does | Packages or tools |
|---|---|---|
| dart-add-unit-test | Writes and organizes unit tests | `package:test` |
| dart-generate-test-mocks | Defines and generates mock objects | `package:mockito`, `build_runner` |
| dart-collect-coverage | Collects coverage and creates an LCOV report | the coverage package |
| dart-migrate-to-checks-package | Replaces `expect` and similar functions | from `package:matcher` to `package:checks` |

Two of the four create test code. The dart-add-unit-test skill targets functions, methods and classes, and it is meant for moments when new logic is being created or a bug is being fixed, so that code remains correct and regression-free. The dart-generate-test-mocks skill has a narrower trigger. It applies when the class under unit test depends on complex external services like APIs or databases, and the mock objects it generates represent those external dependencies.

The other two do something different. With dart-collect-coverage the end product is a report, in LCOV form, built from coverage gathered with the coverage package. With dart-migrate-to-checks-package the work is a substitution in existing code: uses of `expect` and similar functions that come from `package:matcher` are swapped for their `package:checks` equivalents.